# Glossary of streaming terms for the Anthropic Rust SDK

Streaming delivers a Claude API reply as a series of events while it is produced. These entries apply to the Anthropic Rust SDK, which is in beta, and refer to this code:

```rust
let mut stream = client.messages().create_stream(params).accumulate().await?;
while let Some(event) = stream.try_next().await? {
    if let Some(text) = event.text_delta() {
        print!("{text}");
    }
}
let message = stream.final_message().await?;
println!("\n{} output tokens", message.usage.output_tokens);
```

**`create_stream()`**: The method on `client.messages()` that returns events as they arrive.

**`try_next()`**: The call that reads the following event from the stream. The `while let Some(event)` loop repeats it.

**`text_delta()`**: A method on an event. Its return value is an `Option`, so `if let Some(text)` prints only when the event holds text.

**`accumulate()`**: The step that tells the SDK to assemble the whole message alongside the events. It belongs after `create_stream(params)` and before `.await`.

**`final_message()`**: The awaited call that returns the assembled message, including fields such as `usage.output_tokens`. It works after the loop, and it also works with the loop left out.

**Large `max_tokens`**: A condition that requires streaming. The SDK returns an error when such a request isn't streamed. A request with `.max_tokens(64_000)` therefore goes through `create_stream(params).accumulate().await?` and `final_message().await?` even if the program never displays partial text.

**Drop**: The way to cancel. Dropping a stream cancels it, and the same holds for any other request that hasn't finished.